**`name`, `description` and `input_schema`: the keys of a client-side tool**

`name`, `description` and `input_schema` are the three keys of every tool dictionary in the Claude Cookbook customer service agent recipe (April 3, 2024, Python, Claude API). These are client-side tools, which Claude requests and the developer's code runs. Inside `input_schema`, `"type"` is `"object"`, `"properties"` gives each parameter a type and a description, and `"required"` lists the mandatory parameters.

```python
{
    "name": "get_customer_info",
    "description": "Retrieves customer information based on their customer ID. Returns the customer's name, email, and phone number.",
    "input_schema": {
        "type": "object",
        "properties": {
            "customer_id": {
                "type": "string",
                "description": "The unique identifier for the customer.",
            }
        },
        "required": ["customer_id"],
    },
}
```